`tiktoken` belongs to OpenAI: it is that company's tokenizer, the tool that splits text into countable tokens. Run over typical text, it reports about 15-20% fewer tokens than Claude uses, and the gap is much wider on code or non-English input. For that reason it should not be used to estimate Claude token counts. The accurate alternative is the Claude API's `count_tokens` endpoint, `POST /v1/messages/count_tokens`, given the model ID that will be used for inference.